**All our users share one long system prompt on claude-opus-5-6. What Python do I run before opening the doors so it's already cached?**

With the Anthropic Python SDK, make a normal `client.messages.create` call with `max_tokens=0`, pass the system prompt as a text block carrying `cache_control`, and add a throwaway user message:

```python
import anthropic

client = anthropic.Anthropic()

prewarm = client.messages.create(
    model="claude-opus-5-6",
    max_tokens=0,
    system=[
        {
            "type": "text",
            "text": "You are an expert software engineer...",
            "cache_control": {"type": "ephemeral"},
        }
    ],
    messages=[{"role": "user", "content": "warmup"}],
)
print(prewarm.stop_reason)  # "max_tokens"
print(prewarm.content)  # []
print(prewarm.usage)
```

The `"max_tokens"` stop reason and the empty content list are the expected results. Substitute your full prompt, which must reach the minimum cacheable token count for your model and platform, and send the identical `system` value in real requests once the pre-warm completes.